**Q: What goes inside the JSON output format object in the Claude Messages API? I only need the field names.**

The `JSONOutputFormat` object in the Claude Messages API has two fields. The first is `type`, which takes the value `"json_schema"`. The second is `schema`, a map that holds the JSON schema of the format, meaning the description of the JSON structure you have in mind. Anthropic's reference types `schema` as `map[unknown]`. A small example, with a schema describing an object that has one string property, looks like this:

```json
{
  "type": "json_schema",
  "schema": {
    "type": "object",
    "properties": { "city": { "type": "string" } },
    "required": ["city"]
  }
}
```

The outer `type` names the format, while the inner `type` belongs to the schema itself.